Suppose an organization's "Move everything" run brought projects and templates from standalone Claude Design into Claude but left design systems behind. The same organization finds no design system selectable for new decks, designs or chats, and no default in effect. No data has been deleted, and links to existing design systems still work, unless the HIPAA-ready configuration is in use, which keeps them closed until the setting is re-enabled. These signs point to the Design systems setting being off. An Owner switches it on, then chooses "Move what's left" from the Artifacts page banner or the Claude Design menu.